**Q: I always pull my charting library and web fonts from a CDN. Any reason not to do that for a dashboard on my Claude hillclimb eval?**

Skip the CDN here. A page that you build beyond the hillclimb builder's `report.html` fetches nothing over the network: no CDN scripts, no remote fonts and no remote images. It is one self-contained `.html` file, so scripts and styles live inside it and images are inlined as `data:` URIs.

Back this up with a `Content-Security-Policy` meta tag starting from `default-src 'none'`, which also keeps embedded content from making network loads. You get two results. The page opens directly from `file://`, and the eval data it displays remains on the machine.